Anthropic's GitHub repository anthropics/claude-code-playground collects Claude Code setups, skills and demos as separate entries, and its `CLAUDE.md` requires those entries to be self-contained. In practice this means that an entry's dependencies, lockfiles, scripts and instructions live inside that entry's own folder. The file pairs this with a prohibition concerning the top level: "Do not add dependencies, package manifests or tooling at the repository root."